Inference hooks connect Claude to the data security tools an organization already uses. File checks, in beta as of December 9, 2026, let those tools allow or deny a file when someone attaches it in a chat or project, including chats in the unified Claude experience. The decision can rest on the file's Microsoft Purview sensitivity label or on its content. File checks don't cover every file or every Claude surface.